Marisol, an ecology postdoc, has three seasons of messy bird-count spreadsheets. She has been fixing typos by hand and patching together borrowed scripts to get a single plot for her paper.

Claude Science fits her problem. It adds tools for scientific research to Claude, and it is in beta on Pro, Max, Ultra, Team and Enterprise plans. Marisol points Claude at her raw data and works through her question with it. She guides the analysis, and Claude cleans the data, writes and runs the code, and makes the figures for her paper.

After she turns it on at claude.ai/science, she can use Claude Science in chat on the web, desktop and mobile. One exception applies to organizations: those with zero data retention for Claude Code can't use Claude Science in chat.